**I committed `additionalDirectories` to our project's `.claude/settings.json`, but a teammate says Claude Code ignores it. Why?**

The likely cause is workspace trust. Entries for `permissions.additionalDirectories` in a project's `.claude/settings.json` apply only once the person has accepted the workspace trust dialog for that folder, the same condition that governs `allow` rules. Your teammate needs to accept it.

The key itself can go in any settings file: user, project, local or managed. Be aware that project and local entries come with limits on the sandbox write access they grant. If someone needs a directory for one session only, the `--add-dir` flag or the `/add-dir` command adds it on top of whatever the setting lists.